Overlapping confidence intervals for two variants in a hillclimb eval report (claude-api skill, state schema v2) do not show that the variants perform the same. Unpaired intervals, the kind held in `SplitScore` objects, include the variation from one case to another. Subtracting the reference's result from the variant's result within each shared case cancels that between-case variance, which makes a more powerful comparison. A difference can be clearly distinct from zero under this method even though the unpaired ranges overlap. The type that records the paired comparison is `PairedDelta`.